**Q: My teammate sees a "Set up programmatic access" switch when creating an MCP tunnel in the Claude Console. I only get a notice there. What's different?**

Your roles differ. In the **Create tunnel** dialog for MCP tunnels on Claude Platform (research preview), the **Set up programmatic access** toggle appears only when your role can manage federation rules, the Workload Identity Federation rules that programmatic access relies on. Even for people who see it, the toggle starts in the off position.

Without that permission, the Console shows a notice in place of the toggle, and your tunnel stack uses the manual flow: you retrieve the tunnel token and generate and register a CA certificate yourself. You can still finish creating the tunnel, since the remaining steps are the same in both cases.